A release manager wants Claude to show commit history on her machine, so her tool pastes the requested branch name into a command line and runs it. A colleague asks what happens if the "branch name" contains a second command.

That flaw is command injection. The security reference of the `build-mcpb` skill, in Anthropic's `mcp-server-dev` plugin, says a local MCP server that spawns processes should never pass user input through a shell, and it contrasts two forms:

```typescript
// ❌ catastrophic
exec(`git log ${branch}`);

// ✅ array-args, no shell
execFile("git", ["log", branch]);
```

With `execFile`, the value travels as one array argument and no shell is involved. This matters because tool inputs are untrusted and the server runs with the user's full privileges. When wrapping a CLI, the reference says to build the full argv as an array and, if the tool accepts flags at all, to validate each flag against an allowlist.